**Q: I've got several MCP servers configured in Claude Code. I assume I can attach them to a cloud routine with `/schedule`?**

No. MCP servers configured in Claude Code can't be attached to cloud routines. Earlier versions made this hard to see, because `/schedule` showed only a bare "No MCP connectors" message.

Claude Code 2.1.251 improved `/schedule` so that it explains the limitation in place of that bare message. The improvement was to the explanation, and the limitation itself remained: on 2.1.251, `/schedule` tells you that the MCP servers you configured in Claude Code can't be attached to the cloud routine.